A site reliability engineer browsing the anthropics/oncall-kit GitHub repository finds an account of a queue backing up on 2026-06-04 and wonders whether a real outage was published. It was not. The file is `test-fixtures/corpus/threads/INC-2017.md`, one of the kit's test fixtures, and its heading says so:

```
# INC-2017 — 2026-06-04 (FICTIONAL — test fixture)
```

The fixture is written as a chat log. At 13:31, `alerts-bot` reports `mq-depth` firing. A responder, Mel Ortiz, first guesses that upstream CI is slow, rules that out because pipeline durations are normal, checks the `mq.depth` panel and coordinator logs with `grep 'lease\|lock' coordinator.log`, and checks the releases feed for a coordinator deploy. The stated root cause is a mass-retry storm after an infra blip; the fix was pausing retries and draining. The thread resolves at +38m with metrics back to baseline.